**Buyers never even see Claude in our checkout fraud screen. Do they all need EFS eligibility?**

Not with Enterprise Frontier Safeguards (EFS) on Claude Platform. A fraud check where people make a purchase and see just "approved" or "declined" limits both the instructions to Claude and the output. That makes it non-promptable, as long as your product enforces the limits. With EFS on Claude Platform, it could serve end customers (your own customers) who aren't eligible. Only those who store their own safety data and review their own Safety Cases have to be eligible.

A coding assistant is the opposite case. It's promptable, since people give open-ended instructions and get open-ended output, so with EFS it could serve only eligible end customers.